Missing patches, misconfigurations and vulnerabilities are what IT and security teams can find and fix with one of the security products that Anthropic added to Claude Marketplace on November 4, 2026. It works by giving those teams visibility into their endpoints (managed devices) and control over them in real time. The listing comes from Tanium and is named Tanium Cloud.